**A Claude Code setting the HIPAA configuration leaves unchanged**

Applying the HIPAA configuration, the Claude Enterprise setting that puts local Claude Code and Cowork sessions under Anthropic's Business Associate Agreement (BAA), does not alter one research-preview option in Organization settings > Claude Code. That option is off by default, and only an Owner can enable it. If it is enabled, members can use it, but the BAA does not cover it, so protected health information (PHI) must stay out. The option is fast mode in Claude Code.